The `low` effort level, set through `output_config`, is the replacement on Claude Opus 5.6 for disabling thinking to save tokens. Effort controls how much the model thinks. A Python Messages API call that passed `thinking={"type": "disabled"}` to an older model such as `claude-opus-5` should drop that argument, or change its type to `"adaptive"`, and lower the effort:

```python
client.messages.create(
    model="claude-opus-5-6",
    max_tokens=16000,
    output_config={"effort": "low"},  # thinking is always on; effort is the control
    messages=[{"role": "user", "content": "..."}],
)
```

Thinking stays on in this request, because Claude Opus 5.6 can't disable it.